# Reaching the formatting toolbar or "More actions" in a Claude doc

To format a passage in Claude Docs without a mouse, select the text and move to the formatting toolbar. To reach the "More actions" button of a table or code block, place the cursor inside it first. Both moves use the same shortcut: F6, or Cmd+F6 on Mac and Ctrl+F6 on Windows. Shift can't be combined with F6 in a doc, and the way back to the text is either Tab or Escape.